An error that mentions one STS action is fixed by granting two. On Claude Platform on AWS, a 403 `permission_error` might cite `sts:TagGetWebIdentityToken` or `sts:GetWebIdentityToken`, and in either case the IAM principal named in the message should receive the pair. Those STS actions account for two of the three IAM actions behind permission to call the API. The third, granted on the workspace being called, is `aws-external-anthropic:CreateInference`.